**Step independence in the clinical-trial-protocol skill**

Step independence is a design principle of the clinical-trial-protocol skill in Anthropic's anthropics/healthcare repository. It applies to each subskill, the instruction file for one workflow step. A subskill is designed to read only from waypoint files (the saved files in `waypoints/`) rather than from conversation history, to produce complete output in a single execution, to avoid depending on conversation context from previous steps, and to be runnable standalone.